Printing readable progress for a workflow run in Claude Managed Agents (beta), meaning one execution of the agent's multi-agent program, requires saving names early. Phase events carry only an ID, and the API doesn't guarantee that it matches an entry in the run's `phases`. Store names by run ID and `phase.id` when the run is created, drop the run when it ends, and show the raw `workflow_run_phase_id` whenever no name is stored. This Python loop reads the session's event `stream`.

```python
open_runs: dict[str, str] = {}
phase_names: dict[tuple[str, str], str] = {}

for event in stream:
    match event.type:
        case "workflow_run.created":
            open_runs[event.workflow_run_id] = event.name
            for phase in event.phases:
                phase_names[event.workflow_run_id, phase.id] = phase.name
        case "workflow_run.phase_started":
            phase_id = event.workflow_run_phase_id
            key = (event.workflow_run_id, phase_id)
            print(f"Phase: {phase_names.get(key, phase_id)}")
        case "workflow_run.status_ended":
            name = open_runs.pop(event.workflow_run_id, event.workflow_run_id)
            print(f"{name}: {event.result.type}")
```